**When a Linux Zoom Video SDK bot starts audio and subscribes to raw audio**

Subscribing to raw audio is optional in the Zoom plugin's Linux Video SDK example, and it happens only after audio has started successfully. The bot waits for the `onSessionJoin()` callback, starts audio there, and checks the result against `ZoomVideoSDKErrors_Success`. A failure produces the log line "Failed to start audio" with the error code and no subscription. Both calls, `startAudio()` and `subscribe()`, belong to the `IZoomVideoSDKAudioHelper*` returned by `video_sdk_obj->getAudioHelper()`.

```cpp
ZoomVideoSDKErrors err = audio->startAudio();
if (err == ZoomVideoSDKErrors_Success) {
    printf("  Audio started\n");
    audio->subscribe();
} else {
    printf("  Failed to start audio: %d\n", err);
}
```